# Troubleshooting: an `events/*` request returns `-32601`

**Applies to:** MCP clients that use the Events extension as accepted in SEP-3415 (created 2026-10-05, Final), on protocol revision `2026-07-28` or later. Events lets a client subscribe to upstream occurrences through methods such as `events/list`, `events/poll`, `events/stream` and `events/subscribe`.

**Symptom.** The client sends `events/list` and gets the error `-32601` (Method not found).

**Cause.** A server that does not offer the extension gives this answer to any `events/*` request. The request should not have been sent: every `events/*` request starts at the client, and a client MUST NOT send one to a server that has not advertised Events.

**Check.** Look at the capabilities in the server's `server/discover` result. A server with event support lists the extension there:

```jsonc
"capabilities": {
  "extensions": {
    "io.modelcontextprotocol/events": { "listChanged": true },
  },
}
```

If the key is absent, send no `events/*` requests to that server.

**What does not replace the check.** A client MAY put `"io.modelcontextprotocol/events": {}` in the `extensions` of its per-request capabilities, found at `params._meta["io.modelcontextprotocol/clientCapabilities"]`. That entry indicates that the client understands the extension. It is optional, and the rule about the server's advertisement still applies.

**Effect on the rest of the connection.** Core protocol behavior stays the same on both sides when one party lacks Events, so the client keeps using the server as before. The reverse mismatch is also quiet. Outside of `events/*` requests, the extension adds one message, `notifications/events/list_changed`, and it reaches only a client that opted in on a `subscriptions/listen` stream. A client that knows nothing about Events therefore receives no Events messages.